Three things need to be in place for single-cell data that goes into an scvi-tools model: integer raw counts, a selection of 2000-4000 highly variable genes (HVGs), and, for integration, batch information passed as `batch_key`. These are the items that appear under the heading "Critical Requirements" in the scvi-tools skill, one of the analysis skills in Anthropic's bio-research plugin.